# Worked Example: Deriving Request Variants in the Anthropic Java SDK

A developer wants one baseline Messages request for the Claude API plus two variants: one with a higher token limit and one that sends an unusual value for a documented parameter.

The baseline uses `MessageCreateParams` and `Model`, both from `com.anthropic.models.messages`.

```java
import com.anthropic.core.JsonValue;
import com.anthropic.models.messages.MessageCreateParams;
import com.anthropic.models.messages.Model;

MessageCreateParams params = MessageCreateParams.builder()
    .maxTokens(1024L)
    .addUserMessage("Hello, Claude")
    .model(Model.CLAUDE_OPUS_5_6)
    .build();
```

For the first variant, `toBuilder()` converts the baseline into a builder, and `build()` produces the copy.

```java
MessageCreateParams modified = params.toBuilder()
    .maxTokens(2048L)
    .build();
```

Now `modified` has a limit of 2048 and `params` still has 1024, since an already built object is unaffected by later builder changes. The baseline is safe to reuse.

The second variant needs `JsonValue`, the SDK's representation of a JSON value. Its `from(...)` method is the simplest way to make one: it handles `null`, booleans, numbers and strings, maps a `List` to a JSON array and a `Map` to a JSON object, and allows these to nest. For example, `JsonValue.from(List.of("Hello", "World"))` is the array `["Hello", "World"]`.

Passing a `JsonValue` to the builder method of a documented body parameter sets a value that is undocumented or unsupported by the SDK. As an illustration, this sends a string where a list is documented:

```java
MessageCreateParams unusual = params.toBuilder()
    .stopSequences(JsonValue.from("STOP"))
    .build();
```

The technique stops short of three values on a Messages request: `model`, `maxTokens` and a non-null `thinking`. The SDK inspects those before the request goes out, so attempting it makes `create()` and `createStreaming()` throw `AnthropicInvalidDataException`.